Rippling, a back-office platform for small businesses, is a Decagon customer that replaced its automated decision-tree logic with a Claude-powered agent. According to Anthropic's Decagon case study, the agent guides Rippling's clients through complex HR and payroll processes while ensuring compliance with local regulations. Decagon, which supplies the agent, is a software platform for customer support.